OpenTelemetry tracing in the Anthropic TypeScript SDK (`@anthropic-ai/sdk`) produces one span, a trace record of an operation, for every request that the SDK sends. The condition is that your application has registered an OpenTelemetry tracer provider. The spans can then be forwarded to your observability platform, and Anthropic's guide "Set up OpenTelemetry with the Anthropic SDK" explains that step.